Field monitor is a quickstart template for Claude Managed Agents. The agent it defines scans software blogs for a given topic and writes a weekly brief on what changed. Two files make up the template: `agent.md`, which defines the agent, and `deployment-weekly-field-digest.yaml`, which describes a deployment that runs the agent on a schedule.